Customers assembling flat-pack furniture talk to a support bot step by step, and mid-chat the app learns which product revision they own. The developer wants to add that fact, keep the history cached, and avoid managing cache positions by hand.

Automatic prompt caching in the Claude Messages API handles this. In the Python SDK, passing `cache_control={"type": "ephemeral"}` as a top-level argument of `client.messages.create` makes each request cache the conversation so far, and the following request reads the unchanged prefix. Appending `{"role": "system", "content": "The customer owns revision B of the shelf."}` after a `user` turn leaves earlier turns byte-identical, so they still come from cache.

Short chats show no effect yet. Until the conversation reaches the minimum cacheable prompt length, `cache_creation_input_tokens` and `cache_read_input_tokens` both stay at 0.